Is persistent, file-based recall for Claude limited to one of the two Amazon Bedrock variants? Neither variant is left out: Amazon Bedrock and Amazon Bedrock (bedrock-runtime) both support it, and so does Claude Platform on AWS. In each case the access path is the Messages API and no model is excluded. A team that wants an agent to apply feedback from past interactions to new tasks can therefore use Claude's memory tool on any of the three AWS options.